A cemetery-mapping chatbot has an awkward gap: a town council's connection exists, but the reply that carried its credentials vanished in a timeout. The chatbot's records hold no connection ID and no tokens for the council.

In Linked billing (Claude Platform OAuth, beta), the code exchange returns the OAuth tokens only once, and a retry of a used code gives `invalid_grant`. Recovery depends on the scopes, the permissions that the app asked the council to approve:

- **`billing:attribution` alone:** send the council to approve again with the same scope. That exchange returns the same connection ID and a new access token.
- **`offline_access` as well,** the scope that yields a refresh token: approving the same scopes again returns `invalid_grant`. The developer follows the procedure for linking a customer again, in which the app unlinks the council and the council links anew.